Felix wrote careful instructions for Claude in an incident channel and attached the credentials it needs. The channel is shared between his retailer's Stores and Warehouse workspaces on Slack Enterprise Grid. Claude replies, but behaves as though none of his setup exists.

In a channel shared across Enterprise Grid workspaces, Claude Tag (Claude working in Slack channels) uses only the Slack page's settings wherever it answers. The Slack page is the organization-wide root above every workspace and channel in the Claude Tag admin settings. Workspace and channel access bundles, instructions and memory don't reach a Grid-shared channel, and no per-channel override is available.

Editing the channel's page again won't help Felix. What applies in that channel is whatever the Slack page holds, and since that page is the root for the whole organization, changes there reach beyond his one channel.